SEP-2596 (created 2026-04-17), the feature lifecycle policy of the Model Context Protocol (MCP), places one mandatory check ahead of any removal. The Core Maintainers MUST confirm that the migration target named in the feature's deprecation SEP is still Active, meaning the replacement has not itself become Deprecated or Removed. The check applies only where a target exists, since a deprecation SEP may state that no migration path is required.